Sending a failed turn again, without losing earlier tool results, takes a fresh runner in the beta tool runner of `@anthropic-ai/sdk` (Claude API, TypeScript). The old one is spent because a runner can be iterated a single time, and a `const` declaration would block the reassignment. Completed tool calls stay in the carried-over history and are not executed a second time. The broken turn never entered that history, so nothing has to be removed before resending. The property that supplies this history is `runner.params`:

```typescript
// runner was declared with let
runner = client.beta.messages.toolRunner({ ...runner.params });
```